An IT administrator sets an API key in his shell, and his company's Model Context Protocol (MCP) server picks it up when he starts it by hand. Once Claude Desktop launches the same server, it acts as though the key were never set.

MCP servers launched over stdio automatically inherit only a limited subset of environment variables, and the exact set depends on the platform. To supply his own variables, or to override the defaults, he adds an `env` key to the server's entry under `mcpServers` in `claude_desktop_config.json`:

```json
{
  "mcpServers": {
    "myserver": {
      "command": "mcp-server-myapp",
      "env": {
        "MYAPP_API_KEY": "some_key"
      }
    }
  }
}
```

After a configuration change, he restarts the client. The same principle holds for any stdio-based MCP client.